**In what order should I try fixes when my Claude agent's status line rarely changes?**

Begin with the system prompt. Progress updates are the short notes between tool calls that the Messages API shows in beta on models such as Claude Sonnet 5.5, and you ask for them by naming the moments, for example before the first tool call and at the end. In Python:

```python
system="Send a progress note before your first tool call and another at the end."
```

Move to the second fix only if a turn still goes quiet. Have your app count the tool-calling steps that arrive with no update, then send a turn-scoped system message asking Claude for one. Both fixes assume that `thinking.display` is `"updates"` and that the `thinking-display-updates-2026-08-18` beta is sent, since the update blocks are empty by default.